**What to search a Python codebase for before leaving a pre-1.0 SDK**

Three kinds of older usage are worth finding in Python code that calls Claude: requests to the legacy Text Completions API, Messages method calls that pass `top_k`, `top_p`, or `temperature`, and tool runner setups that use the client-side `compaction_control`. All had long been deprecated, and all were among the features taken out when the Anthropic Python SDK shipped v1.0 on August 20, 2026.